**Questions and answers: shipping, testing and sharing an Agent Skill**

*What is an Agent Skill?*
It is a folder of instructions, scripts and resources organized around a SKILL.md file. That file carries the skill's name, a description of what it does and when to use it, and step-by-step instructions. Agents discover skills and load them on demand.

*How does a custom skill get into claude.ai?*
The skill is uploaded to claude.ai as a zip file.

*Does the Claude API have its own route?*
Yes. On the Claude API, a skill is uploaded through the Skills API.

*What should happen once the skill is installed?*
Anthropic advises trying it on real tasks, which show whether the skill triggers.

*What if the skill never triggers?*
Refine the description. Anthropic recommends that fix, and its comparison of skills with other options notes that a skill depends on a well-written description to trigger.

*Why does Anthropic want skills shipped and shared?*
Its article "Building agents with Agent Skills," dated January 22, 2026, said the company was converging on an architecture for general agents, and it presented skills as a paradigm for shipping and sharing new capabilities. In Anthropic's words, "The real value emerges from the collective knowledge base we build together: capturing expertise, transferring it across teams, and making every agent more capable than the last."